**Q: I was reading the output in the Claude Cookbook's customer service agent example and there's a chunk of text sitting before the cancel call. I assumed that was the reply meant for the customer. Is it?**

No, that text was Claude's reasoning about which tool to call. In the sample output of "Creating a customer service agent with client-side tools" (April 3, 2024; `anthropic` Python SDK, model set to `claude-opus-5-5`), the text block ahead of the `cancel_order` tool call was wrapped in `<thinking>` tags and made three points. It named `cancel_order` as the relevant tool, it noted that the function requires an `order_id` parameter, and it confirmed that the user had supplied "O1". The customer-facing confirmation arrived in a later response, after the cancellation result had been sent back to Claude.